A graduate student submitted a few hundred interview transcripts to Claude for asynchronous processing, and his script moves on to the next step straight away, before the work is done. He has been rerunning the second half by hand every so often.

The Batch API on the Claude API handles requests asynchronously, within a 24-hour window, so the script has to wait for the job to finish. In the Anthropic Python SDK, he polls: he retrieves the batch by its ID, checks `processing_status`, and sleeps until the value is `"ended"`. Here `batch` is the object returned by `client.messages.batches.create`.

```python
import time

while client.messages.batches.retrieve(batch.id).processing_status != "ended":
    time.sleep(10)
```

Once the loop exits, he can read the responses with `client.messages.batches.results(batch.id)`.